**Two machines: the user's computer and the cloud sandbox**

The new unified Claude experience on Enterprise plans (Chat and Cowork unified in admin settings) involves two places. One is the cloud sandbox, a virtual machine that Anthropic manages and that runs a conversation's longer tasks. The other is the member's own computer, which can optionally be linked through the Claude desktop app. Several admin controls apply to only one of the two.

**The user's computer.** A device management (MDM) tool carries the device policy for the Claude desktop app. On managed computers, this policy restricts the folders that can be connected and disables user-added local MCP servers and extensions. It can require members to sign in to the organization, and it can switch off computer use. The same tool can run an endpoint detection and response (EDR) sensor inside the VM on the user's computer, a capability that is in beta.

**The cloud sandbox.** The EDR sensor has no coverage here, since the virtual machine is under Anthropic's management. An organization that has set up OpenTelemetry (OTEL) export in Organization settings does receive events from a conversation's cloud session. They are the same events that other cloud sessions send, and they contain metadata only by default. Anthropic recommends using the Compliance API.

**Retention has a similar boundary.** The organization's custom data retention setting doesn't apply to Cowork history stored on a member's computer. It also stops at the edge of chat and Cowork: transcripts and memory kept by Claude Code, Claude Code on the web, Claude Tag, and other products outside those two aren't covered.